**Questions and answers on adapting `anthropics/commerce-agents` to a different business**

These answers describe what the commerce-builder plugin's `/scaffold-commerce-agent` command does.

*Our business has no cart. Do cart tools still show up?* No. An absent system has its config switch turned off, here `enable_cart` on `ShoppingAgentConfig`, and that strips the system's tools and prompt lines on every path. The backend method raises `NotImplementedError` as a guard against accidental calls. The other shopping switches are `enable_orders`, `enable_policies` and `enable_fulfillment`; `MerchantAgentConfig` has `enable_listing_edits`, `enable_inventory`, `enable_pricing` and `enable_campaigns`.

*We don't use Python. What happens?* The packages are ported one module at a time under the same names, with `tools/registry.py` in its original order. The port takes along `test_prompt.py`, `test_gates.py`, `commerce-common/tests/test_fencing.py` and `FakeClient`, and it chooses whether to emit `ui_partial` (see `parse_partial_json` in `streaming.py`).

*What does our frontend need to render?* The event stream. Use `examples/web-shared/protocol.ts`, which mirrors the events in `commerce_common/streaming.py`, and `turn.ts`, where a `ui` event replaces its `ui_partial`. Each component in the role's `PRESENTATION_COMPONENTS` (`enrichment.py`) maps to an existing or new card, with props taken from the payload model in `tools/presentation.py`. Suggestions from `present_suggestions` become chips on the composer. With no frontend yet, start from the `examples/retail/` web apps and run `npm ci` in `examples/`.

*Where are these choices kept?* In the project's `CLAUDE.md`, under `## Commerce agent decision record`, written once the user approves the plan. It names the auth mechanism and the principal's source, never a credential, and is revised when a decision changes because `/add-commerce-flow` and `/author-commerce-evals` read it.